A junior programmer has just joined a startup that plans all its work in Linear. Each time she picks up a task, she would like her coding assistant to have the project and the issue in view, so that she doesn't have to describe them herself.

The answer is to integrate Claude Code with the Linear MCP server. MCP servers let Claude Code pull context from third-party services, including project management systems. Anthropic's June 18, 2025 announcement of remote MCP support says that this integration lets a user work with the context of their active projects. Tom Moor, Head of Engineering at Linear, described it this way: "Linear's MCP integration brings Linear projects and issues directly into Claude Code."